**How the Zoom REST API skill arranges its guides**

The partner-built Zoom plugin in Anthropic's `anthropics/knowledge-work-plugins` repository includes a reference skill named `build-zoom-rest-api-app`, defined in `skills/rest-api/SKILL.md`. Its documentation library for the Zoom REST API falls into four categories: core concepts, complete examples, troubleshooting and references.

Core concepts has three guides. API Architecture explains REST design, base URLs, regional routing, the `me` keyword, ID versus UUID and time formats. Authentication Flows covers four OAuth flows: S2S (Server-to-Server), User, PKCE and Device Code. Rate Limiting Strategy deals with limits by plan, retry patterns and request queuing.

Complete examples has five guides, each built around one job. Meeting Lifecycle follows a meeting through Create → Update → Start → End → Delete, with webhook events. User Management shows CRUD (create, read, update, delete) operations on users, listing with pagination, and bulk operations. Recording Pipeline downloads recordings by combining webhooks with the API. Webhook Server is an Express.js server with CRC validation and signature verification. GraphQL Queries demonstrates queries, mutations and cursor pagination.

Troubleshooting is split in two. Common Errors is about what the API returns: HTTP status codes, Zoom error codes and error response formats. Common Issues is about recurring problems: rate limits, token refresh, pagination pitfalls and other gotchas.

The fourth category, references, holds per-topic files such as `references/meetings.md` and `references/users.md`. A subject can therefore appear in several categories. Rate limits, for instance, have a concept guide, a place in Common Issues and a reference file, `references/rate-limits.md`.